**How `--load-max-error-rate` is evaluated (MCP Inspector CLI)**

`--load-max-error-rate` compares its value against the exact share of failed calls in an MCP Inspector load run: `toolErrors` plus `errors`, divided by `requests`. It does not use the summary's `errorRate`, which is rounded. As with all load thresholds, a value equal to the limit passes. Setting the flag to `0` therefore fails the run as soon as one call has failed.

```bash
mcp-inspector --cli <server> --method tools/call --tool-name search \
  --tool-arg query=mcp --load --load-requests 1000 --load-max-error-rate 0
```